**How to Set Up Foundation-Tier Credentials, Roles and Isolation for AI Agents**

Foundation is the entry tier in Anthropic's guide "Zero Trust for AI agents," described there as the minimum viable security for smaller deployments or initial implementations. These steps follow its recommendations for credentials, permissions and isolation.

1. **Record API keys as a gap.** Keys with rotation policies do not count as a legitimate Foundation posture. The guide argues that rotation does little to raise an AI-assisted attacker's cost when the credential can be grepped out of a lockfile. Move to short-lived tokens first, and bind credentials to hardware wherever you can.
2. **Issue short-lived tokens.** Use an identity provider with OAuth 2.0 or similar token-based authentication. Set expiration in minutes, automate refresh so no human is involved, and keep credentials out of code and configuration files.
3. **Define deny-by-default roles.** Apply role-based access control (RBAC): match roles to agent functions, give each the minimum permissions, and block whatever is not explicitly granted. An agent that drafts email gets email permissions and no access to the finance department file share. The guide treats RBAC as a place to start rather than a destination.
4. **Review static privileges.** Set least-privilege role boundaries at deployment, an approach closely aligned with RBAC. Review and certify permissions periodically, and remove the unused ones.
5. **Isolate by identity.** Give every workload its own cryptographic identity, and have each service accept connections only from callers its policy names. Keep network segmentation as a backstop only, because an attacker who reaches a segment boundary will pivot through it if services on the other side accept any caller from that network.